**The Contact Center reference in the Zoom plugin**

`skills/rest-api/references/contact-center.md` is a file in the Zoom plugin, which sits at `partner-built/zoom-plugin` in Anthropic's knowledge-work-plugins GitHub repository. It is an endpoint inventory for the Zoom Contact Center API, with operations grouped under named categories called tags. Six of its tags are Flows with 11 operations, Inboxes with 18, Logs with 5, Messaging with 1, Notes with 4 and Operating Hours with 14. Every path it lists is relative to one base URL:

```
https://api.zoom.us/v2
```